# Worked example: recovering from a deleted OAuth secret in Claude Desktop

Priya administers Claude Desktop on third-party inference for her company. Users reach Google's BigQuery MCP server through an entry she created in the Enterprise Admin Console, on the **Connectors** page under **Desktop 3P**. The entry uses a Desktop-app OAuth client from the company's Google Cloud project.

A new analyst reports that he can't sign in to BigQuery. Priya asks him for `main.log` from the logs directory on his device, since Claude Desktop records sign-in errors for Google's servers there. The log shows `invalid_client`.

That message has two known causes. The value in **Client secret** may not belong to the OAuth client named in **Client ID**, or the secret may have been deleted in Google Cloud. Priya asks around and learns that a colleague deleted the secret while tidying up credentials.

She repairs it in three moves:

1. In the Google Cloud Console, she opens **APIs & Services → Credentials**, finds the client whose ID matches the entry's **Client ID**, and adds a new secret to it.
2. Back in the BigQuery entry, she replaces **Client secret** with the new value and clicks **Save changes**.
3. She tells users to sign in to the BigQuery server again on the **Plugins** page in Claude Desktop.

Had the cause been a secret copied from a different client, Priya would have followed the same three steps.